**ToolResult follow-up request (Claude on Amazon Bedrock)**

The ToolResult part returns a tool's output to Claude on Amazon Bedrock, and it is sent inside a user message. It must not be sent on its own: the follow-up request carries the whole history in order. For a time question, that means the original user message "What time is it?", then the assistant message with both its text part and its `toolUse` part (Claude's structured tool request), and finally the user message holding the ToolResult part.